**A written summary and an audio file from one job**

Imagine a job in which Claude Mythos 5.1 writes a summary and creates a supported audio file with the code execution tool, and the app then retrieves the file through the Files API on the Claude API. Both outputs are marked, with the app's request and response code left as it was. The summary has Anthropic's text watermark, which also applies to Claude Fable 5.1 text. The audio file has C2PA Content Credentials, as supported images and videos do under the same conditions. The release notes of September 1, 2026 described both marks.